**Who reads Claude Opus thinking blocks**

Claude Opus 5.6 writes thinking blocks that no other model with preserved thinking can read; only Opus 5.6 uses them. Preserved thinking decides which reasoning from earlier turns a Claude model can use. Blocks from Claude Opus 5.5 and Claude Opus 5 travel more widely: Claude Fable 5.2, Claude Mythos 5.2, Claude Fable 5.1, Claude Mythos 5.1, Opus 5.6, Opus 5.5, and Claude Sonnet 5.6 all read them. Claude Sonnet 5.5 and Claude Haiku 5.5 do not.